**Organization settings > Roles** is where an organization that uses custom roles grants the three permissions needed for Claude Science (beta) in Claude: **Chat**, **Code execution and file creation**, and **Chat and Cowork unified**. Editing a role changes it for everyone who holds it. To reach only scientists, create a new role and assign it to a group containing just those members, who keep their other permissions. A new role begins with all of the organization's models, so if you limit models or effort by role, set the same limits on its **Models** tab.